**How an organization protects the variables its hooks depend on in Claude Code**

An organization that needs an environment variable to stay fixed for its Claude Code hooks should set that variable in the `env` block of managed settings. Doing so pins it: the value becomes the organization's decision, and plugins a person installs, which sit in the user tier, can neither set nor unset it through `$.env.set`, the call that writes the session's own environment. The component that enforces the refusal is `sec-default`, the mod built into Claude Code that keeps organizational policy out of the user tier's reach.